**Q: I'm new to Sentry's API, and my token reaches a couple of organizations. Can I list every project at once, and what can I do with a project after that?**

Yes. According to the `sentry-api` skill reference in Anthropic's claude-tag-plugins repository, `GET /api/0/projects/` lists all projects the token can access, across organizations. A single project lives at `/api/0/projects/{org}/{project}/`, where both placeholders are slugs, and that path accepts GET, PUT and DELETE. The PUT body can include fields such as `name`, `slug`, `platform`, `subjectPrefix` and `resolveAge`.

Several sub-paths sit under the project path. The `keys/` path handles client DSNs with GET and POST. With GET, `environments/` shows the environments the project has reported, `releases/` its releases, and `filters/` its inbound data filters. A GET on `users/` lists users seen in error events, with a `query` on email, id, ip or username.